Connor wants one plugin, the expense helper, to arrive on every accountant's machine while the rest of the catalog stays optional. He wrote an installation preference for it in `marketplace.json`, hosted on the company's general web server, and Claude Desktop paid no attention to it.

Claude Desktop on 3P supports per-plugin auto-install, but only from a trusted origin. That means a `url` marketplace served from the origin of the organization's inference gateway or bootstrap server. From there, individual plugins can install automatically without a pin, so the entry needs no `manifestSha256`. On any other origin, Claude Desktop ignores the preferences that `marketplace.json` sets for its plugins.

Connor moves the marketplace to his gateway's origin, leaves the configuration entry's `installationPreference` at `"available"`, marks the expense plugin `"auto_install"` in `marketplace.json`, and gives its archive a `sha256`.